Someone creating a replacement key after a scope failure in the Compliance API can read the acceptable scopes from the error itself. The message lists what the key holds after `Got:` and what would be accepted after `Needed one of:`, for example "Missing required scopes. Got: ['read:compliance_activities'] Needed one of: ['read:compliance_user_data', 'read:org_audit']". One scope from the second list is what the key lacks. The `error.type` on this response is `permission_error`.